**Resume Generator demo: where does the information come from?**

*I assumed I'd have to upload my old CV or fill in a form before the Claude Agent SDK Resume Generator demo could write anything. Is that right?*

No, the input you give it is a name. The Resume Generator demo, part of the anthropics/claude-agent-sdk-demos repository, does its own research on that person through web search. It draws on LinkedIn, company pages, news and GitHub to piece together a professional background. A run starts like this:

```bash
npm start "Person Name"
```

What the searches turn up about the person's current role, earlier experience, education and skills becomes the content of the resume, which the demo then writes out as a `.docx` file.